**Welcome note for a developer joining a C# project that uses Claude**

Hello, and welcome. Here is what you need on your first day with our Claude API code, which is built on the Anthropic C# SDK.

If you start a scratch project, `dotnet add package Anthropic` installs the SDK. Put `using Anthropic;` at the top of the file, and one line gives you a client:

```csharp
AnthropicClient client = new();
```

Please use that bare constructor on your own machine. It resolves credentials from the environment, so any of three things will work: the `ANTHROPIC_API_KEY` variable, the `ANTHROPIC_AUTH_TOKEN` variable, or the profile that `ant auth login` creates. No key has to appear in a file that you commit.

One deployed worker has to run with a specific key, so it builds its client differently:

```csharp
AnthropicClient client = new() {
    ApiKey = Environment.GetEnvironmentVariable("MY_API_KEY") ?? throw new Exception("MY_API_KEY is not set")
};
```

Don't copy this into local scripts. Once `ApiKey` has been set, the client no longer reads an `ant auth login` profile, and that holds even if the assigned value is null. The `throw` stops a missing variable from becoming such a null. Hardcoding a key there is never acceptable.

You will also notice two styles of reading replies. Blocks in `response.Content` have the type `ContentBlock`, a union wrapper around the actual variant. Code that wants a single kind of block uses LINQ, as in `response.Content.Select(b => b.Value).OfType<TextBlock>()`, or the same chain ending in `.OfType<ThinkingBlock>()`. Code that handles several kinds in one loop narrows each block with `TryPick*` methods such as `TryPickText` and `TryPickThinking`. Both styles are valid.